**What kinds of apps benefit from caching tools, instructions, documents and chat history as separate pieces on the Claude API?**

Four kinds of application suit that layout, in which a `cache_control` breakpoint closes each segment: tool definitions, reusable instructions, RAG context (retrieved documents) and conversation history. They are agent systems that use multiple tools, RAG applications with large document contexts, long-running conversations that need to maintain context, and applications that optimize different parts of the prompt independently. The benefit comes from how prompt caching invalidates: a change at one breakpoint invalidates that segment and everything after it, while earlier segments stay valid. Updating the documents therefore still reuses the cached tools and instructions. On models with preserved thinking, editing earlier content can return a 400 error when thinking blocks are sent back, so send mid-conversation changes in a new message.